**Stopping new Claude organizations on a company domain**

A company may want to keep users from creating new Claude organizations, new Console organizations, or personal accounts with its domains. Claude offers a setting for this, but only after domain verification, the single sign-on (SSO) setup step that proves ownership of the domain, is complete. Open the Organization and access settings page, look under Security, and turn on the Restrict organization creation toggle. It covers the domains the organization has verified.